**Keeping scheduled runs away from uncommitted changes**

A local scheduled task in Claude Code Desktop normally works against whatever is in the working directory at run time, so half-finished, uncommitted edits are part of what Claude sees. To separate each run into an isolated Git worktree, create the task first, then open its **Edit** form. If the task's folder is a Git repository, the form offers the checkbox for this, labeled **Worktree**; for other folders it is unavailable.